**Which Claude Desktop on 3P settings Claude Code can replace**

Folder and network limits for the sandbox, when set in Claude Desktop on third-party (3P), aren't guaranteed to hold in a Code session (embedded Claude Code). Managed settings deployed for Claude Code itself are able to take their place. Two more factors decide how far shell commands are limited: whether the sandbox runs on the machine, and which components run outside it. A further effect to plan for is that saved logins may be hidden by the sandbox. Keys delivered in this replaceable form belong to the category "Applied as managed policy".